Linking Customer.io to a data warehouse, a CRM, or another tool is a task that Claude can take on, and so is adding the SDKs to a user's apps. A user who needs either kind of integration work done gets it by connecting Claude to their Customer.io accounts and workspaces with the Customer.io connector from the Claude marketplace.